**Built-in roles alongside custom roles in Claude Enterprise**

Built-in roles and custom roles can be used together in a Claude Enterprise organization. Members on User, Admin or Owner get their permissions directly from that built-in role and are unaffected by custom role permissions. Only members whose role is set to "Custom" are controlled by the group-and-role system. Owners and Primary Owners always have full access to all features. Mixing the two kinds of role allows a gradual migration.